Owen runs a small outdoor-gear rental business. A customer emails, "I want to talk about my charge," without saying which one, and that customer has paid him more than once through PayPal.

When several PayPal transactions match the same customer, the ticket-deflector skill in Anthropic's small-business plugin tells Claude not to auto-pick the most recent one. Claude is to surface all matching transactions and pause. The skill's gotchas file gives this example, which lists amount, date and status for each:

> *"Found 2 PayPal transactions for this customer: (1) USD 49.00 · 2026-03-14 · Completed · (2) USD 129.00 · 2026-04-01 · Completed. Which one is this about?"*

Claude then waits for Owen to confirm before writing the draft. The reason is that a simple "most recent" lookup can produce the wrong draft, for instance when one order was refunded and another was not.